`message_start` opens, and `message_stop` closes, a one-block text reply in the Claude API's raw Server-Sent Events (SSE) stream, the format returned to HTTP clients that skip the SDKs. Inside that frame the block is described by `content_block_start`, `content_block_delta` and `content_block_stop`. Once the block has closed, `message_delta` follows. Listing only the `event:` lines gives this order:

```
event: message_start
event: content_block_start
event: content_block_delta
event: content_block_stop
event: message_delta
event: message_stop
```